**Briefing: Anthropic's article on Claude Code in large codebases**

*What it is.* On May 14, 2026, Anthropic published "How Claude Code works in large codebases: Best practices and where to start." The piece belongs to "Claude Code at scale," a new series on best practices for engineering organizations building with Claude Code at enterprise scale. Its opening claim is that the most successful deployments share recognizable patterns across configurations, tooling and org structure.

*Where Claude Code was running.* At publication, Anthropic reported production use in multi-million-line monorepos, decades-old legacy systems, distributed architectures spanning dozens of repositories, and organizations with thousands of developers. Such settings raise problems that smaller codebases do not, such as build commands that change from one subdirectory to the next, or legacy code scattered across folders with no shared root.

*What counts as large.* The term covers monorepos with millions of lines, legacy systems built over decades, dozens of microservices in separate repositories, or any mix of these. It also takes in languages that teams don't always associate with AI coding tools, such as C, C++, C#, Java and PHP. Anthropic says Claude Code does better there than most teams expect, "particularly as of recent model releases."

*The main argument.* Anthropic calls it a common misconception that the model alone defines what Claude Code can do. In its view the harness, meaning the ecosystem built around the model, determines performance more than the model by itself.

*What the harness contains.* There are five extension points: CLAUDE.md files, hooks, skills, plugins and MCP servers. Language server protocol (LSP) integrations and subagents are two additional capabilities. According to Anthropic, build order matters because each layer rests on the one before, and CLAUDE.md files come first.